The owner of a small online shop receives many small crypto payments and a few large ones. She wants the small ones bundled and the large ones left as separate ledger lines. A TRES Finance rollup rule, which merges repetitive sub-transactions into one daily or monthly entry, can be narrowed with optional fields, and her case calls for the amount bound `maxAmount`.

The tres-rollup-rules skill in the TRES Finance plugin for Claude Code lists these optional fields:

- `senderIdentifier`, `recipientIdentifier`
- `originalSenderPrefix`, `originalRecipientPrefix`
- `methodIds` (a list)
- `maxAmount`, `minAmount`
- `excludeFiat`, `excludeInternal` (both default false)
- `subtxType` (a FinancialAction value)
- `bufferInDays`
- `cutoffTime` (format "HH:MM")
- `rollupInternalTransfersOnly`

All of them have safe defaults and should be set only when needed. Claude therefore adds the one filter she asked for and omits the unused fields from the `rule` object instead of sending `null`.